A QA engineer named Hana is reading a sample of the credential that Claude sends to her company's build service. One timestamp is earlier than the issue time, and she starts drafting a bug report.

The values are expected. The credential is the identity token, a JWT that Claude Tag issues for Federated agent access, and its three times are in seconds since the Unix epoch:

```json
{
  "iat": 1756600000,
  "nbf": 1756599985,
  "exp": 1756600600
}
```

The `iat` claim records when the token was issued. The `nbf` (not-before) claim is 15 seconds before `iat`. That gap is current behavior and may change, so Hana's tests shouldn't hard-code it, and JWT libraries check `nbf` automatically. The `exp` claim is 600 seconds, or 10 minutes, after `iat`. A verifier should allow up to 60 seconds of clock skew when checking `exp`.